**We're wrapping up a pilot and clearing the pilot group's override on a plugin. Some of those people are also in our platform group. What applies to them afterward?**

When you remove a group's installation setting through the Claude Enterprise Plugins API, by sending `DELETE /v1/organizations/plugins/{plugin_id}/installation_settings/{target}` with the group's `rbac_group_` ID as `{target}`, that group's members fall back to the organization-wide value, or to the setting of another group they belong to. So if your platform group holds its own setting for this organization-owned plugin, the overlapping members can fall back to it. Pilot members with no other group setting get the organization-wide value. List the plugin's installation settings with `GET /v1/organizations/plugins/{plugin_id}/installation_settings` beforehand to see what remains.